The first valid response file that Anthropic reads is the one that counts for a Safety Case in Enterprise Frontier Safeguards (beta). The file reports what your team found when it investigated the case's messages. You can replace it until Anthropic reads a valid version, and after that the response can't be changed. Anthropic doesn't tell you when a file is invalid, so compare yours with the validity rules yourself, including its path, required fields, category values, size, and encryption.